Mechanics at a bicycle shop talk to a repair assistant on the Claude API, put the tablet down to adjust a part, and come back. The pauses outlast the default prompt cache lifetime but are nowhere near an hour. The developer is about to switch to the 1-hour cache duration.

A keep-alive deserves a comparison first. It is a request sent during the pause with `max_tokens: 0`, to keep the cached prefix alive. For pauses well short of an hour, it can cost less than the 1-hour duration, which writes to the cache at 2x base input instead of the default's 1.25x.

The advantage is larger on models whose cache reads are cheapest. Read rates differ by model, so work it out for the model in use. The keep-alive can win but is not certain to; decide from the distribution of start-to-start gaps between requests.